**Which events should break my run-following loop?**

*Mine hangs sometimes. What are the exit conditions for a Managed Agents session with dynamic workflows?*

There are two in Claude Managed Agents (beta): a `session.status_idle` with `end_turn` while no workflow run is open, and the session terminating. In Python, inside the `for event in stream:` loop, where `open_runs` is the set of runs created but not yet ended:

```python
match event.type:
    case "session.status_idle":
        if not open_runs and event.stop_reason.type == "end_turn":
            break
    case "session.status_terminated":
        break
```

At every other idle this loop keeps waiting, which may explain your hangs. The stop reasons `budget_reached` (the session is paused at its budget) and `retries_exhausted` (the agent gave up on an error) need handling that you write yourself.